**Where do I get the XML file for deploying Claude in Office, and how do I know I got the right one?**

That file is the manifest for Claude for Microsoft 365 (early access in Claude for Government), and your Claude for Government host serves it at a fixed path:

```text
https://<claude-for-government-host>/office/manifest-fedstart.xml
```

Open the address in a browser and save the file; GCC High and DoD tenants first append `?officecdn=gcch` or `?officecdn=dod`. Then open the saved file and confirm that the `SourceLocation` line names your Claude for Government host. If it doesn't, contact your Anthropic representative. The representative is also who to ask when you aren't sure what your host is.